**Scope** determines which workspace a Developer API key works in. You set it in the Claude Console while creating the key, which is the secret your code uses to call the Claude API. When a single workspace isn't enough, select **Organization** as the scope. That choice adds an obligation: every Claude API request made with the key has to name a workspace in the `anthropic-workspace-id` header.